After finishing a one-skill tutorial, Kwame, a computer science student, wants to see how a real Claude Code plugin is organized. He has been searching forums and piecing together fragments from strangers' repositories, with no way to know which ones follow the intended structure.

Anthropic keeps its own plugins on GitHub, and they serve as complete worked examples of the Claude Code plugin layout. They live in the `plugins` directory of the `anthropics/claude-plugins-official` repository, at https://github.com/anthropics/claude-plugins-official/tree/main/plugins.

A plugin is a directory of components, such as skills, agents, hooks, and MCP servers, that Claude Code loads as one unit. Its manifest sits at `.claude-plugin/plugin.json`, and component directories such as `skills/` go at the plugin root. Kwame can open the plugins in that GitHub directory and compare them with his own folder to see this layout in finished form.